# Deleting a Code Artifact in the Claude Compliance API

The Claude Compliance API has one call for removing a Code Artifact, an object that can have several versions and that is identified by a tagged ID. The call is named Delete Code Artifact:

```
DELETE /v1/compliance/apps/code/artifacts/{artifact_id}
```

Its scope is the whole Artifact. The Code Artifact is permanently deleted together with all of its versions, and because the operation is destructive, it cannot be undone after the request is accepted.

The endpoint has a single path parameter, `artifact_id`. It is a string that holds the Artifact's tagged ID, meaning an ID whose first characters mark the kind of object. For a Code Artifact the tag is `cart_`, so a value looks like `cart_abc123`.

Deletion happens in two stages, and the HTTP response reports only the first. A 200 status says that the deletion has been initiated and that the Artifact is claimed. The content itself is removed asynchronously, so the removal may still be in progress when the caller reads the response. A program that records a 200 as "content is gone" overstates what the status means; "deletion started" is the accurate record.

The body of a successful response is a small object. Its `type` field always holds the constant string `"code_artifact_deleted"`, which serves as the confirmation of deletion. Its `code_artifact_id` field is a string that names the Artifact that was deleted, which lets a caller match the response to the ID that it placed in the path.